**Q: Here's part of my Claude Opus 4.6 request. Which of these fields survive the move to Claude Fable 5.2?**

```json
{
  "top_p": 0.9,
  "top_k": 40,
  "thinking": {"type": "enabled", "budget_tokens": 8000}
}
```

None of them. Code from Claude Opus 4.6 or earlier drops the sampling parameters `temperature`, `top_p` and `top_k`, and it drops the manual thinking budget. On Claude Fable 5.2, `thinking: {type: "enabled", budget_tokens: N}` returns a 400 error.

The replacement for the budget is an effort level. Claude Fable 5.2 always uses adaptive thinking, in which the model determines when and how much to think, and the effort parameter controls how deeply. All five effort levels are supported, and the default is `high`.